**I've used plenty of beta features, and I'm sending the right header, but the user sign-out call says my organization isn't enrolled. Isn't the header all it takes?**

For this endpoint, the header alone isn't enough. The Claude API's Sign Out User endpoint, `POST /v1/organizations/users/{user_id}/sign_out`, is in beta for Claude Enterprise organizations, and the beta also has to be enabled for the organization making the call.

Where it isn't enabled, the request returns `400` with the `error_code` `organization_not_enrolled_in_beta`, found at `error.details.error_code` in the response body. The error message names the beta value that the endpoint requires. Every request still needs the header `anthropic-beta: admin-user-sign-out-2026-10-08`, since omitting it also produces a `400`.